**A remote service takes over a minute to say anything**

Gareth, a geospatial developer, connected Claude Code to a map-rendering service over HTTP. Large requests need about 90 seconds before the service begins its reply, and those requests don't get through.

The service is an MCP (Model Context Protocol) server. Claude Code gives an HTTP, SSE, or claude.ai connector server 60 seconds by default to start responding to each request. To allow more time, Gareth sets a value above `60000` milliseconds in one of two places.

He can use the `MCP_TIMEOUT` environment variable:

```bash
MCP_TIMEOUT=120000 claude
```

He can instead set the `timeout` field in the server's configuration entry above `60000`. That field also caps the whole tool call, so its value should cover the full rendering time.